A chess-coaching site keeps its analysis engine and game archive on one server in its office, and the developer wants an agent to run that engine where it already lives instead of shipping it elsewhere.

Claude Managed Agents (beta, header `managed-agents-2026-04-01`) executes tools in Anthropic-managed cloud sandboxes by default. A self-hosted sandbox moves tool execution, files and network egress to infrastructure the developer controls. In Python, it is an environment with the `self_hosted` type:

```python
import anthropic

client = anthropic.Anthropic()

environment = client.beta.environments.create(
    name="self-hosted", config={"type": "self_hosted"}
)
print(environment.id)
```

Only the execution moves. Anthropic continues to run the agent, and the inputs and outputs of each tool call still travel to Managed Agents on Anthropic's side, so the model can read the engine's results and decide what to do next.